Round five of tuning a SQL-writing assistant never starts. The eval runner exits without scoring anything, and the developer remembers that a teammate adjusted the grader that morning.

This is the harness gate in `/claude-api hillclimb`, the workflow for iteratively improving a Claude app against a fixed eval. The runner script, the grader and any file the eval command executes are listed in `_state.json.harness_paths`. When any listed file has changed since the user last ran the runner with `--approve-harness`, the runner refuses to start. An unreviewed edit therefore shows up as a stopped round instead of a silently different eval.

The developer reviews the teammate's grader change and, if it is acceptable, runs the runner with `--approve-harness`. The gate has a limit: it only detects changes to the files it digests. The actual boundary is the session allowlist for the runner command.